**The `usage` object of a dream (`BetaDreamUsage`)**

`usage`, of type `BetaDreamUsage`, holds the token counts of a dream in the Claude API's Dreams API (beta). A dream is an asynchronous job that produces a reorganized version of a memory store from past sessions. The counts stop changing once the dream's `status` is `completed` or `failed`. Cancellation is the exception among the final statuses: after a cancel, the counts can keep changing even though the status stays `canceled`.